# How to run your first Claude Cowork task on a local folder

Claude Cowork lets you hand Claude a complete job and review the result. These steps cover a first run with files stored on your computer.

1. **Open Cowork.** On the home page, use the mode picker and select Cowork.
2. **Choose a starting point.** Newcomers have two suggested routes: install a plugin made for your role, or pick an ambitious task, one that stretches over many steps, files or sources.
3. **Give Cowork a folder.** Cowork reads and writes files in place on your machine, so nothing has to be uploaded first or downloaded afterward. Claude Chat, the conversational mode, does not have this local folder access.
4. **Describe the goal.** For example: "Build one spreadsheet that combines the figures from the reports in this folder."
5. **Watch the sidebar when you want to.** The actions that Claude takes are listed there.
6. **Step in if the direction is wrong.** You can interrupt the task and redirect it at any moment.
7. **Answer approval requests.** Before a consequential step, Claude asks for your approval. Sending an email, posting a message and changing a file that sits outside your working folder are all steps of this kind.
8. **Collect the output.** Look in the folder you provided, because Cowork saves what it makes beside the input files.

In the spreadsheet example, the new file appears next to the reports. If the job also called for emailing the spreadsheet to a colleague, Claude would ask for your approval before sending it.